Consider two teams using thinking on the Claude API. One is building a chat interface and wants Claude's summarized reasoning to appear live, before the reply; the Anthropic example for that team is "Streaming thinking summaries". The other is building an agent that calls tools and needs reasoning both between those calls and from one turn into the next. That team should turn to "Build an agent that thinks across tool calls", whose sample project is a small inventory agent.